Effort on Claude Sonnet 5 influences how much the model uses its tools, in addition to tuning intelligence against token spend. The levels for this Claude API parameter are `low`, `medium`, `high`, `xhigh`, and `max`, with `high` as the default on Claude Sonnet 5. In agentic search and in coding, the `high` and `xhigh` settings show substantially more tool usage. That makes effort a lever to pull when an agent needs to work with its tools more actively.